Legacy ZDR affects what happens when a company accepts the Platform Zero Data Retention terms in Anthropic's Verification Portal. With Legacy ZDR, acceptance turns on access with zero data retention (ZDR) to the Claude models that the terms cover. That access spans every workspace without 30-day retention in the organizations that serve the company's end customers, meaning its own customers. Before accepting, the company should review how to separate eligible end customers' traffic from the rest.